Sending "Hello, Claude" from Java with the Anthropic Java SDK is a two-step job: describe the request, then hand it to the client's messages service. In this example, `client` is an existing `AnthropicClient`, the token limit is `1024L`, and the model constant is `Model.CLAUDE_OPUS_5_6`:

```java
MessageCreateParams params = MessageCreateParams.builder()
    .maxTokens(1024L)
    .addUserMessage("Hello, Claude")
    .model(Model.CLAUDE_OPUS_5_6)
    .build();

Message message = client.messages().create(params);
```

The first step uses `MessageCreateParams.builder()`, and the second uses `client.messages().create()`, whose result is a `Message`.